An online shop needs 300 product listings checked against supplier spec sheets. Its lead agent passes each listing to a helper, but the work moves in waves, with each group waiting for the previous one.

The cause is a limit in Claude Managed Agents (beta): a session can hold 25 child threads at once, where a thread is the separate event stream in which a delegated agent works. A roster, the list of helpers in `subagents.predefined_agents`, has to run 300 pieces in batches.

Any task with more pieces than those 25 threads can hold calls for a dynamic workflow run, in which the agent writes a program that runs many agents in phases and the server executes it in the background. The shop sets `multiagent` to `{"type": "multiagent_20261001", "workflows": {"type": "enabled"}}` (not available on Amazon Bedrock) and tells the agent in its `system` prompt to start a run for large listing checks.